A freelance engineer has API access through two different organizations and is deciding which one to use for a demo of a personal finance chat. He has Node and his credentials ready and wonders whether any account setting matters. One does. The CopilotKit finance assistant quickstart in Anthropic's claude-quickstarts repository lists, among its prerequisites, an organization with 30-day data retention.

The reason is model availability: `claude-fable-5` is not available under zero data retention. An organization with zero data retention therefore doesn't meet the quickstart's requirements. The engineer should check which of his organizations has 30-day retention and use credentials from that one, either by exporting `ANTHROPIC_API_KEY` or through an `ant auth login` profile. Those credentials also need the Managed Agents beta.